A backup archive from a logistics-mapping startup ends up in a public folder, and it contains the private key that the company's agent server uses to vouch for its agents.

In self-hosted Claude Managed Agents, that is the signing key behind workload authorization grants (beta), the short-lived JWTs that the server trades for OAuth tokens. Whoever holds it can sign as any agent, and a leaked key works until every authorization server drops it.

The operator acts in two steps. First, and right away, they follow each leak rule that comes with setting up the agent identity issuer, treating authorization servers as receivers under those rules. Second, they have each authorization server revoke the agents' tokens. Revocation is not a guaranteed cutoff, because a revoked token can still work until it expires.